Local rules on matters such as termination protections, notice periods, mandatory leave and work authorization differ from country to country, differ again by role, headcount and industry, and change often. A stored reference table of countries is therefore left out of the design, and every country is treated as needing verification. In its place, Claude drafts a structured briefing request for outside counsel and is told not to depend on the skill's own knowledge. This approach is Step 4 of the international-expansion skill in Anthropic's employment-legal plugin.